**Q: What's the unit of measurement for a message thread test, a request or a conversation?**

The whole conversation. A Claude API message thread lets each call after the first send only its new messages, and each of those continues needs the ID of the last response. A later call therefore can't be timed apart from the calls that came before it.

Two places run full conversations and suit the job: your eval, or the application's own timing. Keep prompt caching on in both the threaded and the unthreaded version. Before collecting numbers, confirm from a second request's bytes that the API accepted `thread`, and then read time to first token over the calls after the first.